At a freight-tracking startup, the cloud administrator is drafting an IAM role for the colleague who will add the company's own encryption key to Claude. He wants to name individual actions for signing in, adding a key and looking at keys.

Customer-managed encryption keys (CMEK) on Claude Platform on AWS map each of those tasks to IAM actions that the signed-in principal must have:

| Task | IAM action |
| --- | --- |
| Sign in | `aws-external-anthropic:AssumeConsole` |
| Add a key | `aws-external-anthropic:RegisterKey` |
| View keys | `aws-external-anthropic:ListKeys` and `aws-external-anthropic:GetKey` |

Viewing takes both actions, so the role should include `ListKeys` and `GetKey` together. The permissions belong on the IAM principal that the colleague signs in with. Attaching the key to a workspace is a separate task with its own permissions.